**Why did Retry trigger a web fetch prompt in Cowork?**

*My message failed, I hit Retry, and Claude asked permission for the URL in it. Something similar happened when another app prefilled my message.*

Both are cases where Claude asks first in a Cowork task that runs on your computer. If a link is only in a message that failed to send, and you send that message again with **Retry**, Claude asks before fetching it. Claude also asks about a link in a message whose text an app or a web address put in the message box. Editing that text before you send it doesn't remove the prompt.

This describes the latest version of Claude Desktop. Earlier versions and cloud tasks can differ, and not every account has this prompt.